To see where solo AI use makes a team repeat itself, write down three questions that come up most weeks and give them to an AI along with your team size. Have it ask who else probably raises each one, explain what breaks when the answers disagree, and lay out in a short table what one shared agent answering visibly would change. The key instruction reads:

```
Finally, say what would change if one shared AI agent like you answered it once where everyone could see it. Keep it to a short table.
```

Claude Academy's "Why multiplayer AI matters" lesson titles this exercise "Find your team's repeats."